**Q: What about hard links under Anthropic Sandbox Runtime? Can one be used to modify a file outside my writable paths?**

On Linux, an existing one can. A hard link is a second name for the file itself, so if a file outside the allowed write paths already has a hard link inside one of them, a command running under Anthropic Sandbox Runtime (srt) can write to that file through the link. The limit is that a sandboxed command cannot create such a link; it has to be there already. On macOS, srt promises nothing for a file in that situation. Symbolic links are handled differently: on both Linux and macOS, a write through a symlink that leads out of the allowed write paths is refused.